**Glossary: span names and attributes in Claude Managed Agents tracing**

These terms apply to OpenTelemetry traces of Managed Agents sessions, available for all models on the Claude API, Claude Platform on AWS and Claude Models on Google Cloud (Anthropic managed). A span records one step of a trace.

**Request span.** Every Sessions API request made to a session gets one.

**Turn span (`anthropic.session.turn`).** There is one for each agent turn. Its children cover each model request, each outcome evaluation and each tool that the API runs. The tool span reference lists the cases in which an API-run tool gets no span there.

**`anthropic.tool_use <name>`.** This is a tool that the API ran, found inside the turn. For bash, the span is `anthropic.tool_use bash` and carries `gen_ai.tool.name = bash`.

**`anthropic.custom_tool_use <name>`.** This is one of your own tools, run by the SDK's session tool runner after the turn that asked for it. The SDK emits it, so it exists only when SDK tracing is set up.

**`gen_ai.tool.call.arguments` and `anthropic.tool_result.content`.** On a tool span, the first holds what the tool was called with and the second holds what it returned. Both need the Full content mode (`content` in the SDK). The default mode, Metadata only, leaves out prompts and responses.

**`gen_ai.conversation.id`.** Its value is the session thread ID, so it selects a single thread. Sorted by start time, those spans read as a transcript.

**`anthropic.session.id`.** This is the grouping key for an entire session. Apply it across traces, because a later request sent from a new root trace puts spans in another trace, and multiagent orchestration can give a session several threads.